# Agent Battle setup in order, from clone to first run

These are the stages that the `/cwc-setup` Claude Code command lays out for Agent Battle, the Minecraft workshop on Claude Managed Agents in the anthropics/cwc-workshops repository.

**Stage 1: variables.** Claude runs this check:

```bash
for v in PARTICIPANT MINECRAFT_EULA; do
  if [ -z "${!v:-}" ]; then echo "MISSING: $v"; else echo "OK: $v"; fi
done
[ -f .env.event ] && grep EVENT_URL .env.event || echo "NO .env.event"
```

A `MISSING` line halts the process until the participant exports that variable. `PARTICIPANT` can be any unique name. `ANTHROPIC_API_KEY`, from console.anthropic.com, is optional when SDK OAuth or workload-identity auth is available. Three other values, `EVENT_URL`, `LEADERBOARD_KEY` and `MC_SEED`, live in `.env.event`, which `setup.sh` reads automatically, so Claude is told not to block on them. An empty `EVENT_URL` there selects SOLO mode, meaning a local event server plus one quick-tunnel, which is the correct mode for at-home practice.

**Stage 2: setup.** Claude runs `./setup.sh 2>&1` and captures all the output.

**Stage 3: verdict.** Output that ends with the boxed `OPEN THIS IN YOUR BROWSER` block signals success. A `✗`, printed by a `die()` line, signals failure; Claude matches it to the playbook in CLAUDE.md, applies the fix and runs the idempotent script again until `▸ ready`. For an error outside the playbook, it explains what it sees and asks whether to dig in.

**Stage 4: handoff.** The participant opens `http://localhost:8088/view` to see the bot's camera and edits the `AGENT = dict(...)` block in `my_agent.py`. Typing `/cwc-fix` calls for help if anything breaks.

**Stage 5: playing.** Each `python3 my_agent.py` run lasts 5 minutes and posts to the leaderboard, where the best run counts. Adding `--eval` produces a scorecard in about 30–60 seconds without a run.